A special education teacher reviewing a tiered set asks how it separates a hint for students from a private reminder for her, and where sentence starters belong.

Anthropic's k12-lesson-differentiation skill uses the `callout` block in `differentiation.json`, its baseline file for the teacher plan and worksheets. It has four kinds:

```
{type: callout, kind: special|student-task|teacher-note|student-note, label, text}
```

`special` marks the one anchoring fact per artifact, the target standard, typically once. `student-task` covers any task students do, such as the exit ticket prompt. `teacher-note` is an aside the teacher reads but does not say aloud, such as a watch-for. `student-note` is a reminder students read on their worksheet, such as a hint card. Her sentence starters fall outside all four: a sentence support students write from is plain text near its task, not a callout.